`run.py` (Python) and `run.ts` (TypeScript) are the place to start in Anthropic's Computer Toolset Quickstart. The script builds the example VNC driver, which executes the model's desktop tool calls, and hands it to the SDK's tool runner. It prints each of the model's messages as it arrives: the tool calls, then the final answer. Since `run` uses only the SDK's abstract toolset, a different driver works the same way. The developer builds it, passes it in `tools`, loops over the tool runner and closes it when the loop ends.